Anthropic's "How to prepare for AI-driven code modernization projects" gives a rule for refining the agentic workflow: "You should modify the workflow, not each change, when issues surface." The stated goal has two parts. Once the run is scaled, changes should meet the certificate, which is the set of conditions defining a correct change, almost everywhere. Reviewers should also be comfortable merging under the promotion policy, the tiered review path agreed in advance.